Mei leads quality assurance for a mobile game studio. Her team has connected its issue tracker to Claude, and Claude can file bugs there. The trouble is that it doesn't know the team's habits, so testers keep explaining where crash reports belong and how to tag them.

A custom skill covers this gap. A skill is a folder with a `SKILL.md` file of instructions that Claude loads when a task matches the skill's description, and it can teach Claude how a team uses a tool it has connected. For an issue tracker, that means which project new issues go in, and which labels and template to use. Mei writes those conventions into the skill's instructions.

The connection itself still comes from the MCP connector, which provides the live link to the tracker. The skill tells Claude how to use the connector but can't reach the service itself.